The MCP client span, introduced in Claude API tracing on December 15, 2026, covers the traffic that the API sends to your MCP servers. Each request and each notification gets one, for example `initialize`, `tools/list`, and `tools/call`. The spans are produced on the Messages API and in Claude Managed Agents sessions. Your server receives a `traceparent` that references the MCP client span for that request or notification.